Blocking a whole suffix like `co.uk` or `com` is not possible with a Claude Managed Agents web filter, because bare TLDs and registry suffixes are refused. Local and private-style names are refused too: `localhost`, one-word names like `intranet`, and anything ending in `.internal`, `.local`, `.localhost`, `.localdomain` or `.invalid`. No form of IP address is accepted either. A domain with non-ASCII characters is usable only in its Punycode spelling, which uses `xn--`. These exclusions hold for both `blocked_domains` and `allowed_domains` on `web_fetch` and `web_search`.